A team member who has worked out how a variance analysis should be run, or how a client deck should be put together on the firm's template, can save the method so it repeats instantly later. The whole workflow then runs as a single click. Anthropic's name for such a saved workflow is a skill, and skills are available inside the Claude for Excel and Claude for PowerPoint add-ins.